**Q: The small-business plugin's README says every skill pauses before acting, so crm-autopilot must ask for a second confirmation before logging an email to HubSpot in its example, doesn't it?**

Not in that example. The log-email happy-path walkthrough for the crm-autopilot skill in Anthropic's small-business plugin does have an approval-gate step, the fifth of six, but the activity write happens inline with no separate gate. The stated reason is that the user explicitly asked for it, with the words "Add this thread to the deal."

The same step notes that no contact-creation announcement is needed. The sample contact, Sarah Lin, already existed in HubSpot, so the skill had no new contact to create or announce.